When an input calls for heavy libraries to parse PDFs or spreadsheets, or for a specific SDK, those go in the `packages` of the Claude Managed Agents environment (pip, npm, apt and others). When the agent should carry preferences, past decisions or lessons about what worked from one run to the next, a memory store holds them. For a service that lives only on an internal network, the candidate is an MCP tunnel, but its research preview status means Claude's instruction is "flag, don't promise". These mappings belong to the founder interview guide of Anthropic's launch-your-agent skill.